A technical lead at a land trust wants to see what Claude could call before her staff start asking it about Maryland properties. Maryland Community Compass, the State of Maryland's free neighborhood development platform, publishes the tool names for its MCP server, the connection through which Claude gets more than 20 read-only tools. Apart from those for funding, zoning, and community plans, the lookup and utility tools include:

```
geocode_address
lookup_parcel
lookup_environmental
lookup_historic
lookup_natural_resources
lookup_vacancy_notices
lookup_neighborhood_indicators
get_statistics
list_filter_options
get_data_sources
```

Six of these begin with `lookup_`, two with `get_`, one with `list_`, and one is `geocode_address`. Her staff need no authentication to use the server, but their requests must come from a US-based network.